Nadia has just become team lead for four support agents at a software company. Each agent writes to customers in a different voice, and a reply to a long-standing client often reads the same as a reply to someone who signed up last week. She would like drafting help that takes the circumstances into account.

Anthropic's GitHub repository anthropics/knowledge-work-plugins contains a customer-support plugin, and one of its skills is draft-response. That skill drafts a professional, customer-facing response tailored to three things: the situation, the customer relationship and the communication context. The plugin is primarily designed for Cowork, Anthropic's agentic desktop application, though it also works in Claude Code. Nadia can install it with:

```
claude plugin marketplace add anthropics/knowledge-work-plugins
claude plugin install customer-support@knowledge-work-plugins
```